# Migration plan: moving an executor from Claude Opus 4.7 to Claude Opus 5.5

**Current setup.** A data-pipeline agent calls the Claude Messages API with the beta advisor tool. Claude Opus 4.7 is the executor (the top-level `model`), and Claude Sonnet 5.5 is the advisor that it consults for strategy.

```json
{
  "model": "claude-opus-4-7",
  "tools": [
    {"type": "advisor_20260301", "name": "advisor", "model": "claude-sonnet-5-5"}
  ]
}
```

A Sonnet model advising an Opus model is supported in this case: Sonnet 5.6 and Sonnet 5.5 can both advise Opus 4.8, 4.7 and 4.6 executors. The opposite arrangement would be rejected, since neither Sonnet 5.6 nor Sonnet 5.5 accepts an Opus 4.x advisor.

**What the move removes.** Opus 4.7, like Opus 4.8, accepts 13 advisors: Mythos and Fable 5.2, 5.1 and 5, Opus 5.6, 5.5 and 5, Opus 4.8 and 4.7, and Sonnet 5.6 and 5.5. Opus 5.5 accepts 9, the same count as Opus 5.6, Opus 5, Fable 5 and Mythos 5. The four lost are the two Sonnet models and the two Opus 4.x models, so the present advisor cannot stay.

**Step 1: change the advisor.** Switch the tool's `model` to `claude-opus-5` while Opus 4.7 is still the executor. Both executors accept it, so rollback remains possible. Avoid `claude-opus-4-8`, which works today and fails after step 2.

**Step 2: change the executor.**

```json
{
  "model": "claude-opus-5-5",
  "tools": [
    {"type": "advisor_20260301", "name": "advisor", "model": "claude-opus-5"}
  ]
}
```

The lower version number on the advisor is fine, because Opus 5.6, 5.5 and 5 can advise one another in any direction. Their only other options are the six Mythos and Fable models.

**Risk.** Doing step 2 first would send Opus 5.5 with `claude-sonnet-5-5`, which returns a `400 invalid_request_error` naming that pair.